Claude Enterprise organizations face two restrictions in the Usage and Cost Analytics API. First, reports cannot be split by API key, workspace or service tier, which rules out per-key reads, per-workspace reads and reads of the batch share. Second, when the plan is seat-based, `GET /v1/organizations/analytics/usage` and `GET /v1/organizations/analytics/cost` both reflect usage credits only, so their figures should be read with that scope in mind.